**Q: I'm following the Zoom plugin's Component View example and wondering how the browser gets its signature. What does that request look like?**

In the `zoom-meeting-sdk-web` skill's example for Zoom Meeting SDK Web Component View (the embeddable option), the browser sends a JSON POST containing `{ meetingNumber, role: 0 }` to a sample backend endpoint, `/api/signature`:

```ts
const sigRes = await fetch('/api/signature', {
  method: 'POST',
  headers: { 'Content-Type': 'application/json' },
  body: JSON.stringify({ meetingNumber, role: 0 }),
});

if (!sigRes.ok) throw new Error(`signature_fetch_failed:${sigRes.status}`);

const { signature, sdkKey } = await sigRes.json();
```

When the response is not ok, the code throws an error whose message carries the response status. Otherwise it reads two fields from the JSON reply, `signature` and `sdkKey`, and later passes both to `client.join()`.